A mathematics professor is deciding whether to bring an AI tool into her group. Feature lists tell her little; she wants to hear what changed day to day for another academic lab.

Anthropic's page for the Claude Team plan for scientists, a discounted plan for academic and nonprofit research groups, quotes a customer from an academic research group: "'I figured out how to do [insert X] with Claude' has become a frequent refrain in discussions with my team. Claude is enabling my academic research group to acquire new skills and accomplish analysis tasks far more quickly."

The customer names two effects, learning new skills and finishing analysis tasks faster. This is one customer's testimonial and comes with no measurements, so the professor can read it as that group's reported experience.